Rafael, a site reliability engineer, keeps asking Claude Code to examine long configuration dumps. He notices that Claude takes in only part of a file at first and goes back for more, and he wants each pass to cover a different amount.

This is how the Read tool in Claude Code treats big text files. A single Read call returns content up to a token limit. For a text file beyond that, Claude reads in pages, using the `offset` and `limit` parameters to select each portion. Rafael doesn't need to cut the dumps into pieces himself.

To change how much one call can return, he sets the `CLAUDE_CODE_FILE_READ_MAX_OUTPUT_TOKENS` variable, which controls the token limit.